Owen maintains a C# helpdesk bot and keeps a hand-typed list of what the team's ticketing server can do. The list falls out of date whenever someone changes the server.

Because that server speaks the Model Context Protocol (MCP), his program can ask it directly. In the C# MCP SDK (the `ModelContextProtocol` package), `ListToolsAsync()` on a connected `McpClient` returns the tools available on the server, and `tool.Name` gives each tool's name:

```csharp
await using var mcpClient = await McpClient.CreateAsync(clientTransport);

var tools = await mcpClient.ListToolsAsync();
foreach (var tool in tools)
{
    Console.WriteLine($"Connected to server with tools: {tool.Name}");
}
```

Here `clientTransport` is the `StdioClientTransport` holding the command that starts the server. The loop prints one line per tool. In the C# client tutorial (.NET 10.0 or higher), the same `tools` value is later handed to Claude through chat options.